A portfolio manager reviewing an internal draft complains that the argument for the stock runs as two solid pages of prose, followed by a page holding nothing but charts. The author asks how the material is supposed to be arranged.

The report template of the initiating-coverage skill, in Anthropic's anthropics/financial-services repository, assigns pages 3-5 to Investment Thesis & Risks and attaches a layout principle to them. Text is to be interspersed with 2-3 charts across those pages. Each page should have both text and graphics, and the template says never to have pages with text only or charts only.

The draft breaks the rule both ways. The fix is to move each chart next to the text it supports, so that all three pages mix the two. This matches the template's general guidance against leaving a single chart on its own page.